A PHP site for a sheep-breeding cooperative asks Claude to propose pairings that avoid close relatives. For large flocks, the reply sometimes contains no recommendation at all, although the request ran for a long time.

The cause is the output limit. Thinking, the reasoning Claude does before it answers, counts toward `max_tokens` on the Messages API, and long thinking can use all of it before the answer starts. The field is spelled `maxTokens` in PHP, `.maxTokens()` in Java, and `MaxTokens` in C# and Go.

Two direct fixes exist. The developer can raise `maxTokens` to leave room for both reasoning and answer, or lower effort, the setting for how readily and deeply Claude thinks. Resumable Messages, which are in beta, offer a third route: Claude continues the same reasoning in another request.